**My Claude Tag routine is suddenly an hour off**

*"I specified 9am Pacific, so I thought daylight saving was handled. Since the clocks changed, the Slack summary arrives at 10. Bug?"*

That's expected behavior. A Claude Tag routine (a standing scheduled job) is pinned to a fixed UTC time, even if you named a timezone when creating it. Each daylight saving change therefore moves its local time by one hour, following the direction of the clocks. A job running at 9am Pacific lands at 10am once clocks spring forward, or at 8am once they fall back. To correct it, ask Claude to reschedule the routine to the local time you want:

```text
@Claude move the standup summary to 9am Pacific
```